A support case drafted by Ask Claude, the administrators' panel in the Claude for Government admin portal, can include information that Claude read from the portal. Each email address that the administrator didn't type appears in the draft as `[email address]`. Pasting the draft into Anthropic's support chat takes its contents outside the Claude for Government FedRAMP High boundary, since that chat isn't inside it.